**Q: Can Claude make an event tracker out of email threads? How long does it take?**

Yes, and Claude Academy lists this use case at about 15 minutes. With the Gmail integration turned on, you describe the event and the details you want. Claude then searches your inbox for the confirmation emails, reads through each response to find what you asked for (dates, locations, logistics and the like), and arranges all the answers in a spreadsheet. A conference organizer, for instance, can have Claude find speaker confirmations among the replies to about 45 invitations and lay out each speaker's session topic, time preference and A/V needs.